A research assistant for a chemistry lab installs packages at the start of each session. After the operator of its self-hosted Claude Managed Agents server turned on the proxy that keeps secrets out of sandboxes, those downloads began failing with `403` errors.

The proxy is the egress gateway, `cma-egress`. While it is on, it is the sandboxes' only path to the internet, and it returns `403` for a request to any host missing from the server's `egress.allowed_hostnames` setting. An unlisted download host produces this symptom.

The remedy is to list every host that the agent's commands download from, as exact public hostnames with no wildcards. In the Compose stack, they go on the comma-separated `CMA_EGRESS__ALLOWED_HOSTNAMES` line in `.env`, followed by `docker compose up -d`. On Kubernetes, the operator adds them and then applies the change to the settings file.